# Questions TypeScript developers ask before leaving the Claude Agent SDK

These answers cover a move from `@anthropic-ai/claude-agent-sdk` to Claude Managed Agents, which is in beta (beta header `managed-agents-2026-04-01`). On Amazon Bedrock, some of the migration guidance does not apply as written, so read the guide to Claude Managed Agents for Amazon Bedrock first.

**Do I have to learn a new mental model?**
Very little of one. Agents, tools, and sessions exist in both products. An Agent SDK agent executes in a process that you operate, while a Managed Agents agent executes in Anthropic's infrastructure. The bulk of the work is finding the API-side equivalent of each SDK configuration object.

**What happens to the `options` object that I pass to `query()`?**
You stop building it for every run. Its role passes to an agent that you create one time, with `POST /v1/agents`, `ant beta:agents create` in the CLI, or `client.beta.agents.create(...)`. The server stores that agent and versions it. Python users make the same change for `ClaudeAgentOptions(...)`.

**Where does `systemPrompt` go, and what about my `CLAUDE.md` files?**
Both end up in one place, a single `system` string on the agent. The field is spelled `System` in C# and Go, and `system_` in Ruby.

**My `mcpServers` block holds both servers and authentication. Can I copy it over?**
It has to be split in two. The MCP servers are declared on the agent, and their credentials come from a vault supplied on the session.

**Which setting replaces `permissionMode` and `canUseTool`?**
Each tool gets its own `permission_policy`, set to `always_allow`, `always_ask`, or `auto`. When a call pauses for your approval, your client answers with a `user.tool_confirmation` event. The Python names `permission_mode` and `can_use_tool` map to the same policy.